**Could someone walk me through choosing which GitHub repos Claude Tag gets in one specific channel?**

You need the **Owner** role or the **Claude Tag Admin** permission in your Claude organization. Then:

1. Go to **Organization settings > Claude Tag**. Under **Claude's access**, select the **Claude's connectors** tab and open **GitHub**.
2. Under **Assign access**, find your channel's row. The **Slack** row covers every workspace and channel. If the place isn't listed, click **Add place**, choose it under **Where**, and click **Add**.
3. In the **Access** column, click **Select access** (or the repositories already picked there) and select each repository. To attach a bundle that holds repositories instead, select it under **Bundles** in the same picker.
4. Click **Save changes**.